**`sshTransport` (beta) and the OpenSSH default**

`sshTransport`, a beta setting for third-party (3P) deployments of Claude Desktop, keeps the app's built-in SSH library when set to `builtin`. That choice became an opt-in on macOS and Linux with v2.110.0 (2026-09-15), which changed SSH connections in Code sessions to run through the device's OpenSSH `ssh` program by default. Under the new default, the organization's own SSH setup applies, for example Kerberos sign-in and `ssh_config` options.